Mintlify had two further efforts under way when Anthropic wrote its case study on the documentation platform's use of Claude. It was building multi-repository documentation orchestration, intended to maintain consistency across related codebases. It was also exploring proactive documentation intelligence, which would identify gaps in documentation before they became support issues.